Starting from a blank Terraform file, a two-person studio making a tabletop-campaign narrator would like a working model to copy. Their aim is a space of their own and GitHub deployments that need no saved secret.

The `organization/federated-ci` example in the `anthropics/terraform-provider-anthropic` repository is that model for the Claude API. It sets up four things for a team: a workspace, a service account with the developer role in that workspace, a federation issuer, and a federation rule. Together the issuer and rule let the team's GitHub Actions workflows act as the service account with no stored credential.

The version of this example in Anthropic's documentation puts its resources on the default provider block. These are organization resources, so an organization admin signs in before applying:

```bash
ant auth login --profile admin --scope org:admin
terraform apply
```